**Who stops a write that shouldn't happen?**

Picture a Claude API agent that has been told not to modify files and requests a write anyway. The component able to refuse is the application's own code that executes tool calls. Limits belong there because telling Claude about a restriction carries no guarantee of compliance, even when the instruction arrives with operator standing in a system message. Read-only mode is a typical limit to enforce at that layer.